**Q: Our enterprise deployment of Claude Code defines MCP servers in `managed-mcp.json`. Developers also want the cloud connectors from claude.ai. Can the two load together?**

They can, with the `allowAllClaudeAiMcps` managed setting. Claude Code 2.1.149, released May 22, 2026, added it as an enterprise feature. The setting loads claude.ai cloud MCP (Model Context Protocol) connectors alongside `managed-mcp.json`.

You keep `managed-mcp.json` in place, and the claude.ai connectors are loaded in addition to it. Since `allowAllClaudeAiMcps` is a managed setting, it belongs in the managed settings of your enterprise deployment. Developers can run `claude --version` to check that they are on 2.1.149 or later.